A genealogy site splits scanned parish records across a home-made loop of model calls and then stitches the answers together with a script. The developer who maintains it would like an agent to plan and run that split itself, but she can't tell which API to look in.

The place is the Managed Agents API, which offers the capability as dynamic workflows. An agent writes a workflow, a program that runs other agents, collects what each returns and combines the results, and the server executes it in the background as a workflow run. Dynamic workflows on Managed Agents have beta status and support all models, so her choice of model doesn't block the move. To use them, she sends the required beta header `managed-agents-2026-04-01`, turns on the `workflows` setting in the agent's `multiagent` block, and follows each run on the session's event stream.